An external auditor asks Claude Code for an audit log export and watches it pause, check, and pause again. He wants to know how long this goes on and what each result means.

The tres-report-create skill for TRES Finance defines a polling loop that queries the latest report by name and reads its `status`. `IN_PROGRESS` means Claude waits about 60 seconds, for example with `sleep 60` in a shell, and queries again. `DONE` means the `link` field holds the presigned download URL, and Claude proceeds. `ERROR` means the report generator rejected the inputs, for example because a required filter was missing. In that case Claude reads the failure message, fixes the params and re-triggers; it does not silently retry the same call. The loop repeats up to 10 times, with about 60 seconds between attempts.